**`invalid_request_error` and `thread_not_found`: the async tool statuses**

`invalid_request_error` (400) and `thread_not_found` (404) are the errors to plan for when a Claude Messages API request uses async tools, meaning it has the wait tool, a running result, or a late result. The 400 covers misuse of async tools, and the API returns it before calling Claude. The 404 applies to message threads, where a request that sends a result can receive it. Batches behave differently: an unsupported async request there ends with an `errored` result.